Candidates weighing an offer compare the whole compensation package rather than base salary alone, according to Anthropic's `human-resources` plugin in the `anthropics/knowledge-work-plugins` repository. It therefore advises putting the total figure in the offer instead of showing only base pay. This advice, labeled "Include total comp", is one of the tips in the `/draft-offer` skill, which drafts offer letters for new hires.